How much of Claude's thinking disappears from a Messages API turn depends on which off value the model takes. If the whole turn runs without thinking and only text and tool calls come back, the request used `thinking.type` of `"disabled"`, as Claude Haiku 5.5 does. If just the up-front reasoning is gone while progress updates still show up as thinking blocks, the request used `"between_tools"` on Claude Sonnet 5.5. On those two models, each value works only at `high` effort or lower.